**Method name for streaming Messages in the Anthropic Java SDK? And what type comes back?**

The method is `createStreaming` on `client.messages()`, and it returns a `StreamResponse<RawMessageStreamEvent>`. Open it in a try-with-resources block and read the events from its `stream()` method:

```java
import com.anthropic.core.http.StreamResponse;
import com.anthropic.models.messages.RawMessageStreamEvent;

try (StreamResponse<RawMessageStreamEvent> streamResponse = client.messages().createStreaming(params)) {
    streamResponse.stream()
        .flatMap(event -> event.contentBlockDelta().stream())
        .flatMap(deltaEvent -> deltaEvent.delta().text().stream())
        .forEach(textDelta -> System.out.print(textDelta.text()));
}
```

The two types come from different packages: `StreamResponse` is in `com.anthropic.core.http`, and `RawMessageStreamEvent` is in `com.anthropic.models.messages`. The `params` argument is a `MessageCreateParams` holding the Claude model, the token limit and the messages. If you also want the finished message afterwards, pass the events to a `MessageAccumulator`.